**`Anthropic.Models.Beta.Messages`: names sorted into two columns (C#, Anthropic 13.1.0)**

`Anthropic.Models.Beta.Messages` holds the types for beta Claude API Messages calls in the C# SDK, and in version 13.1.0 it applies the `Beta` prefix inconsistently.

| Prefixed | Not prefixed |
|---|---|
| `BetaUserMessageParam`, `BetaMessage`, `BetaToolUseBlock`, all block param types | `MessageCreateParams`, `MessageCountTokensParams`, `Speed`, `Display`, `Effort`, helper unions such as `Tool` and `ContentBlock` |

Message and block types fall in the left column. The unprefixed `ContentBlock` helper union is not the type of a beta response's blocks, which are `BetaContentBlock`.